A subtitling company's dashboard has a Cancel button for its caption-editing agent. The developer's draft handler halts the agent, posts a polite "thanks, that's all" note into the conversation, and removes the run straight away.

Two of those steps need to change. The agent runs as a session of Claude Managed Agents on Claude Models on Google Cloud (Anthropic managed), where a running session is stopped in this order:

1. Send the session a `user.interrupt` event. No `user.message` event should follow it, so the thank-you note is dropped from the handler.
2. Wait until the session's status is `idle`. The handler needs this wait before any cleanup.
3. Archive or delete the session if it is no longer needed.

Step 3 is conditional. An editor who still needs the session can leave it in place once it is `idle`.